**Adding, editing and removing Claude Tag Slack channels**

An organization can create, list, read, change and delete Slack channel entries for Claude Tag through the API. Creation is a POST and listing is a GET on /v1/organizations/claude_tag/slack_channels, while a single channel is addressed at /v1/organizations/claude_tag/slack_channels/{id} with GET, POST or DELETE. Updates use POST. The Anthropic TypeScript SDK collects these beta operations in `client.beta.organization.claudeTag.slackChannels`.

```typescript
const { slackChannels } = client.beta.organization.claudeTag;

await slackChannels.create({ ...params });       // BetaClaudeTagSlackChannel
await slackChannels.retrieve(id, { ...params }); // BetaClaudeTagSlackChannel
await slackChannels.update(id, { ...params });   // BetaClaudeTagSlackChannel
await slackChannels.list({ ...params });         // BetaClaudeTagSlackChannelsPageCursor
await slackChannels.delete(id, { ...params });   // BetaClaudeTagDeletedSlackChannel
```